**Which account gets you into the Code tab**

Before installing anything, check your plan. If you subscribe to Pro, Max, Ultra, Team, or Enterprise, you can install the Claude desktop app and begin a Claude Code session in the Code tab by the ordinary steps. People who authenticate with an Anthropic Console API key, or who reach Claude through a third-party provider, are treated differently: their case is the desktop app's exception to the Claude subscription requirement, handled apart from the regular desktop quickstart.